**How to assign colors and fonts with the Tech Innovation theme**

Tech Innovation is a theme in the `theme-factory` skill of Anthropic's `anthropics/skills` repository. Its definition gives each color and each font a stated role, and these steps follow those roles when styling a presentation.

1. Start with the background. Dark Gray, `#1e1e1e`, is the color that the theme designates for deep backgrounds.
2. Put the text on top. White, `#ffffff`, is listed for clean text and contrast.
3. Choose the main accent, meaning the color that draws attention to important elements. In Tech Innovation this is Electric Blue, `#0066ff`, described as the "vibrant primary accent."
4. Add highlights with Neon Cyan, `#00ffff`, which the theme calls its "bright highlight color."
5. Set every header in DejaVu Sans Bold.
6. Set the body text in DejaVu Sans.

The palette appears in the theme file in this form:

```markdown
## Color Palette

- **Electric Blue**: `#0066ff` - Vibrant primary accent
- **Neon Cyan**: `#00ffff` - Bright highlight color
- **Dark Gray**: `#1e1e1e` - Deep backgrounds
- **White**: `#ffffff` - Clean text and contrast
```

These four entries are the whole palette. The two accents are easy to confuse because both codes begin with `00` and end in `ff`. The middle pair of digits separates them: `66` for Electric Blue and `ff` for Neon Cyan.